Custom PDF reports, interactive HTML reports and scheduled reports are among the outputs promised by one database plugin for Claude. Its marketplace listing adds dashboards, visualization, predictive analytics and advanced statistical analysis, and it presents all of these as coming from a comprehensive Business Intelligence layer. That layer, in the listing's account, is BlazeSQL, offered in the Claude marketplace under the name Blaze SQL.